Phase 3 of the Canopy build plan, from Anthropic's archived repository anthropics/riv2025-long-horizon-coding-agent-demo, is the frontend. It opens with a typed fetch wrapper that uses endpoints from `@canopy/shared`, then React Query hooks around it such as `useProjects`, `useIssues` and `useSprints`. Routing and the global layout follow, then project and issue CRUD, board and backlog views with drag-and-drop, sprint planning, and epics. Later steps add MiniSearch search, a JQL-like filter parser, burndown and velocity charts, and a dashboard home page. The agent commits after each major feature group.